Steve Klementowski, VP of AI at the cybersecurity company Cyera, commented in Anthropic's Cyera case study on the Claude-based skill that the company's sales team used to draft outreach. The skill was built from Cyera's top-performing business development representatives (BDRs). Klementowski said of it: "It's not only a time-saving thing. It's also trying to drive quality improvements."